**When delegation between agents is more restricted on your server**

A team finds that part of its agent-to-agent setup is limited, or missing altogether, on its self-hosted Claude Managed Agents server. The server's configuration is a place to look, or a question for whoever runs the server. Within multiagent orchestration, those settings control one capability in two ways, by limiting it or by turning it off, and that capability is dynamic workflows.